# Troubleshooting: Claude Fable 5.1 Is Shaky on Events from Late Summer 2026

**Symptom.** An assistant built on Claude Fable 5.1 handles older topics well, but its answers about August 2026 cannot be relied on. The team assumed that a model released on September 1, 2026 would know everything up to that day.

**Cause.** Release date and knowledge are different things. The reliable knowledge cutoff, meaning the date through which a model's knowledge is most extensive and reliable, is June 2026 for Claude Fable 5.1. Its training data cutoff is June 2026 as well.

**Changes that leave the cutoff where it is.**

- Upgrading to Claude Fable 5.2 lowers the price to $8 / $40 per million input / output tokens, but its knowledge cutoff is also June 2026.
- Switching to Claude Haiku 5.5 (from $0.10 / $0.50, 1M context, 128K max output, adaptive thinking, default effort `medium`) again lands on June 2026.

**Changes that help.**

1. Supply the recent material in the prompt, where the model can read it directly.
2. Evaluate a model with a later cutoff. Claude Opus 5.6 and Claude Sonnet 5.6 both reach October 2026. Opus 5.6 costs $4 / $20 and Sonnet 5.6 costs $2 / $10. Each has a 1M context window, 128K max output, and adaptive thinking that is always on, in which the model decides how much to think.

**Check after switching.** The `effort` parameter steers thinking depth, and its Claude API default differs across the lineup. Claude Fable 5.1 and Fable 5.2 default to `high`, while Opus 5.6, Sonnet 5.6 and Haiku 5.5 default to `medium`. A request that never set `effort` will run at another level once the model changes.